**Cleaning up and moving between Claude Code worktrees**

Git's own cleanup commands, `git worktree prune` and `git worktree remove`, could clear away worktrees managed by Claude from Claude Code 2.1.157 (May 29, 2026) onward, because those worktrees were no longer kept locked after the agent was done. Moving from one Claude-managed worktree to another without ending the session also became possible in that version, through `EnterWorktree`.